A Unity project that uses the Zoom Video SDK needs a backend token endpoint alongside the Unity build itself. The reason lies in how the work is divided: the backend produces the short-lived Video SDK token, while Unity handles wrapper setup, joining, scene updates and leaving. This division, and the endpoint prerequisite that follows from it, are described in the Unity Video SDK skill of the partner-built Zoom plugin for Claude, hosted in Anthropic's knowledge-work-plugins repository on GitHub.